Emeka, a field biologist, sent his bot three photos over Discord and can't find them anywhere on the machine running Claude Code.

The Discord plugin for Claude Code does not auto-download attachments. When a message arrives, the `<channel>` notification lists each attachment's name, type and size. The assistant fetches a file only when it actually wants it, by calling:

```
download_attachment(chat_id, message_id)
```

This tool downloads all attachments from that message to `~/.claude/channels/discord/inbox/` and returns file paths and metadata. Emeka's photos appear in that folder only after the call.

Older files follow the same route. The `fetch_messages` tool, which pulls recent channel history, marks messages with attachments as `+Natt`, and `download_attachment` saves them to the same inbox folder.